A consultant wants a recap of her inbox every morning. Her developer wrote the script, told it to run on a timer, and is now hunting for the field where the time of day belongs.

In the email-agent demo from anthropics/claude-agent-sdk-demos (Claude Agent SDK, TypeScript), such a script is a listener with the `scheduled_time` event. Listeners for this event need a cron scheduler, a component that runs jobs according to time expressions. The cron expression is not part of the listener's `config`. It is stored separately, for example in a config file or database, as a mapping from listener ID to expression:

```typescript
interface ScheduleConfig {
  listenerId: string;
  cron: string;
}
```

The developer sets `event: "scheduled_time"` in the listener, stores `{ listenerId: "daily_summary", cron: "0 9 * * *" }` for 9am daily, and passes that mapping to the scheduler.